**Q: My manager asked who's on the hook if our MCP tunnel goes down, Anthropic or Cloudflare. What do I tell her?**

Neither company has committed to keeping it available. MCP tunnels on Claude Platform, the feature that connects a workspace to private Model Context Protocol servers, are a research preview that Anthropic provides "as-is". That means no commitment on uptime, none on support, and none on continuity, and Anthropic may modify or discontinue MCP tunnels at any time. The underlying transport depends on Cloudflare, a third-party network provider, and Cloudflare makes no availability commitment for that transport either. Tell her that both the feature and the network beneath it come without an availability promise.